Limits written into a prompt are all that currently restrain the discount assistant at a candle and home fragrance shop. The developer wrote "never cut too deep" and hopes it holds during the holiday sale.

The merchant agent in Claude for commerce, an open-source reference blueprint on Claude, handles this with guardrails, the store's limits on what a change may do. Examples include maximum price move, promotion depth, restock size, campaign budget, and protected fields.

Each guardrail is checked at two moments. The first check runs when a change is staged, that is, recorded as a proposal for review. The second runs when the change is applied, which happens only after a person approves it outside the chat.

When the agent recommends a price change or promotion for the candles, the recommendation stays within those guardrails and comes with a margin preview.